# Questions and answers: `call refused` and `result withheld` in Claude Code mods

**What do these two lines have in common?**
Both concern a hook in a Claude Code mod that checks an action, such as a `tool.call` hook. Claude Code has to copy a value to the hook or back from it, and either line means that copy failed.

**Did the action run?**
The wording in the transcript or debug log tells you. After `call refused`, Claude Code refused the action in your hook's place. After `result withheld`, whatever the tool did stays done, and Claude is given a note to read in place of the tool's result.

**What does Claude see?**
What comes back to Claude can include either of these phrases:

```
could not be given to a hook that checks it
a hook that checks this result could not hand back its answer
```

If Claude mentions one of them, look for a `call refused` or `result withheld` line.

**Where is that line?**
An interactive session started with `--plugin-dir` shows mod problems as dim lines in the transcript. For an interactive session that runs a mod installed from a marketplace, start with `claude --debug` and read the debug log.

**Do I need to change my hook?**
It depends on the rest of the line. The text `could not be given its argument` means your hook didn't run at all, so leave the hook as it is. The text `is not plain data: nesting deeper than 28000 levels` points at your data, and the remedy is to cut down the nesting in the values the hook returns or passes on.